A clinic's data analyst opens Cowork in Claude Desktop, finds that it works, and concludes that she can hand it a folder of patient files. Her Claude Enterprise organization has HIPAA enabled, but the Primary Owner hasn't applied the separate HIPAA configuration for Claude Code (local mode) and Cowork (local mode).

At this stage Cowork is available but not covered under the Business Associate Agreement (BAA), so the files must stay out of it. Claude Code is covered only with zero data retention (ZDR) enabled, and ZDR is available on qualified accounts only. Without ZDR, Claude Code is also available but not covered. Protected health information (PHI) must not be used with a product that isn't covered. The analyst should ask the Primary Owner about the configuration, currently offered only to organizations with an Anthropic account team.